**Q: Printing chunks to the console works fine in my notebook. How do I get Claude's streamed text from Amazon Bedrock into an actual web app?**

In a real application, your server typically forwards each text chunk to the frontend instead of printing it, using WebSockets or Server-Sent Events. The flow runs like this: the server calls `converse_stream`, reads events from `response["stream"]`, and takes the text out of each `contentBlockDelta` event at `event["contentBlockDelta"]["delta"]["text"]`. It sends that chunk to the chat app, and the UI updates in real time to display the growing response. If Claude yields "You can", "host a" and "Postgres", for example, the server passes each piece along and the user watches the sentence build on screen.